**Lab exercise: letting sandboxes call one API through the egress gateway**

*Goal.* On a self-hosted Claude Managed Agents server, let sandboxes reach `api.example.com` on port 8443. That API expects its credential in an `X-Api-Key` header, and the credential is an `environment_variable` vault credential. Write the `egress` block of the YAML settings file before you read the solution.

*Solution.*

```yaml
egress:
  gateway_enabled: true
  gateway_key_file: /etc/cma/gateway.key
  ca_cert_file: /etc/cma/gateway-ca.pem
  gateway_proxy_address: gateway.example.com:3128
  allowed_hostnames:
    - api.example.com:8443
  swap_header_names:
    - Authorization
    - X-Api-Key
```

The paths and the proxy address are placeholders.

*Check your answer.*

- `gateway_enabled` must be `true`. With the default of `false`, the server neither works with the gateway nor accepts `environment_variable` credentials, and any other `egress` setting keeps it from starting.
- Three settings are mandatory. `gateway_key_file` points to the key that the gateway presents to the server. `ca_cert_file` points to the PEM certificate of the gateway's certificate authority. `gateway_proxy_address` is the `host:port` where sandboxes find the gateway's proxy port.
- The hostname must be public and exact, and here it needs its port. Written bare, it would permit 443 for `https` and 80 for `http`, which misses 8443. Written with the port, it permits 8443 and nothing else.
- `swap_header_names` names the request headers where the gateway may place a credential's value. Your list overrides the default of `Authorization` instead of extending it, which is why both headers appear.
- `gateway_listen` is absent, so the server's second listener, which serves only the gateway, uses `:8410` on every interface.

After saving the file, restart the servers and confirm that they started.